The Message Batches API is the part of the Claude API that takes Messages API requests and processes them asynchronously. Its endpoint is `POST /v1/messages/batches`. A developer submits a group of requests, called a batch, and collects the results after processing has ended. Batched requests cost 50% of standard prices, and that reduction covers all token usage.